How does `ant apply` know which record of resource IDs to use? By default the `ant` CLI starts in the current directory and searches upward for its lockfile. A project that sends the same files to two Claude API workspaces, or to two organizations, keeps a separate lockfile per target, because the command rejects one that doesn't match the organization or workspace of the active credentials. Select the right file for each run by passing its location to `--lock-file <path>`.